**Sandbox checkpoints in Claude Managed Agents**

A sandbox checkpoint is the saved sandbox state that Claude Managed Agents (beta) records when a session goes idle. It preserves the full sandbox state, which includes the filesystem, the installed packages, and any files the agent created. The preservation has a time limit: sandbox state lasts only 30 days from the creation of the sandbox, and activity doesn't lengthen that period.